Owner access (beta) is a permission that gives a Claude Enterprise custom role all the admin permissions of an Owner. It matches the Owner role, not the Primary Owner role. A user who has it keeps full admin access, yet their capabilities, connectors, and models are still governed by the custom roles assigned to their groups. Built-in Owners skip custom roles entirely, so before this permission existed, an organization had to pick between making someone an Owner and managing that person's access with custom roles.